`severity_id` is fixed at `1` (Informational) on every Open Cybersecurity Schema Framework (OCSF) 1.6.0 event mapped from an Anthropic Compliance API Security posture activity. No field of the activity feeds this attribute, so it stays the same from one event to the next. An alert's priority is set in the detection rule that raises the alert.